# Worked example: a three-tier ladder ending at Claude Opus 5.6

A coding assistant on the Claude API starts each session on Claude Haiku 5.5, climbs to Claude Sonnet 5.6 for harder turns and to Claude Opus 5.6 for the hardest. It replays every `thinking` block. On each request the API's *model check* decides whether the current model can read each block, and an unreadable block is left out while the request still succeeds. The rules for the two 5.6 models below have not yet been observed directly.

**Step 1, Claude Haiku 5.5 to Claude Sonnet 5.6.** The reasoning survives. Six other models read Claude Haiku 5.5's blocks: Claude Sonnet 5.5, Claude Sonnet 5.6, Claude Opus 5.5, Claude Opus 5.6, Claude Fable 5.2 and Claude Mythos 5.2. A destination outside those six would answer with 200 and drop the blocks as `model_binding_mismatch`.

**Step 2, Claude Sonnet 5.6 to Claude Opus 5.6.** Both earlier tiers remain readable. The two 5.6 models each read Claude Opus 5.5, Claude Sonnet 5.5, Claude Haiku 5.5, Claude Opus 5 and earlier Opus, Sonnet and Haiku models. Claude Opus 5.6 further reads Claude Sonnet 5.6, Claude Fable 5.2 and Claude Mythos 5.2. No other exit from Claude Sonnet 5.6 preserves its thinking.

**Step 3, back down to Claude Sonnet 5.6.** This is a downgrade. Claude Opus 5.6's blocks are readable by no other model, so they are absent from that request, while the Claude Haiku 5.5 and Claude Sonnet 5.6 blocks are still used.

**One condition on all steps.** Blocks from these three models, like those from Claude Fable 5.2 and Claude Mythos 5.2, work only in the producing account or a linked one. The ladder keeps its reasoning only if its tiers run under the same or linked accounts.